Setup and relationships should fill a new hire's first day, with deep work held back until Week 2 so that Day 1 is not overloaded. The plan should also fit the job, since onboarding an engineer differs from onboarding a designer. Both pieces of advice appear among the tips of the `/onboarding` skill, which Anthropic ships in the `human-resources` plugin of its GitHub repository anthropics/knowledge-work-plugins.